Before lunch, Hannah left a session running in the background to migrate her test suite. Now she wants to get back into it, read its output, or shut it down, and she can't remember the commands.

Claude Code 2.1.251 (August 28, 2026) made them easier to find. It added `attach`, `logs`, `stop`, `respawn`, and `rm` to the help output, so she can list them with:

```
claude --help
```

If she instead tries `--resume` on a background session that is still running, the message she gets was also improved in that release. It names the exact command to use, in this form:

```
claude attach <id>
```

Hannah copies the command from the message, which already carries her session's ID, and runs it to attach to the running session.